The role labels `anthropic.com/role=dispatcher` and `anthropic.com/role=sandbox` select the pods to stop first in a self-hosted Claude Managed Agents restore on Kubernetes. Before the database swap, scale the dispatcher (which manages sandboxes) to zero, wait up to two minutes for its running pods to go away, and delete the sandbox pods:

```bash
kubectl -n cma scale deployment cma-dispatcher --replicas=0
kubectl -n cma wait --for=delete pod -l anthropic.com/role=dispatcher \
  --field-selector=status.phase=Running --timeout=2m
kubectl -n cma delete pod -l anthropic.com/role=sandbox
```

Repeat the three commands per environment, replacing `cma` after `-n` with that environment's namespace.